Exact details in a frontend brief get followed precisely by Claude Sonnet 5. A brief might call for a cold monochrome atmosphere, list hex colors such as `#E9ECEC` and `#11171B`, fix a 4px corner radius, request a square, angular sans-serif, order the page from hero to benefit grid to ingredients to cta, and set hovers to `transition: all 160ms ease out`. Writing at this level of detail is the approach known as specifying a concrete alternative, which reliably overrides the model's default visual style.